When users of Claude Desktop at an agency can see their Claude for Government connection in the in-app configuration window but cannot edit it, even after turning on developer mode, the app is behaving as designed. Values saved earlier in that window are disregarded as well. The cause is a configuration profile from the agency's management system: setting almost any key in it, for example `bootstrapUrl` or `disableDeploymentModeChooser`, makes the device managed. Only a few keys that Claude Desktop exempts can be set without putting the device into this managed state.